Third-party sales of Anthropic shares to the general public are likely offers of an investment that may have no value. Anthropic's warning covers direct sales, "forward contracts," tokenized securities and other mechanisms alike. The reason is the set of transfer restrictions in Anthropic's bylaws, under which a sale or transfer of its stock, or of an interest in it, is void unless the Board of Directors has approved it.